**Advice column: a founder who wants to see where Claude spend goes**

*"I started building on the Claude API with my own Claude Console account. Now I have three engineers and want to track cost with code or a tool. I can't create an Admin API key, and the tutorial I found uses `/v1/organizations/cost_report`. Where do I begin?"*

Begin with the account. An individual Claude Console account can't create an Admin API key. Open the Organization settings page at `platform.claude.com/settings/organization` and set up an organization. Once a company has a Claude Console organization, it can use the Admin API with it.

Then reconsider the tutorial. That endpoint belongs to the Usage and Cost API, which is still supported for Claude Console organizations but is a legacy API. You have nothing built yet, so write against the Usage and Cost Analytics API. It is in beta and reports usage and cost with more ways to group and filter. If one of your engineers has already written something on the legacy API, it can be migrated.

You may not need code at all. Several partners provide ready-made integrations for Claude API usage and cost, and the right one depends on your question:

- To forecast costs as well as track them, look at CloudZero, a cloud intelligence platform.
- To manage cloud and AI costs on one FinOps platform, look at Harness.
- To observe LLM cost and usage on a FinOps platform, look at Vantage.
- To learn which Jira work items the usage and cost belong to, look at Tempo.